**Q:** I ran `claude purge` to clear out a project, and Claude Code said `Sessions stay for a folder with a similar name`. Should I just purge that folder too?

**A:** Only if that folder is this project's old path. The message names a folder whose name resembles your project's, and Claude Code left that folder's sessions in place. A similar name doesn't prove that the two are the same project, so check the path in the message first. If you recognize it as the place where this project used to live, pass it to the command:

```
claude purge <path>
```

If the folder isn't this project's old path, don't run `claude purge` on it.